**Discovering and polling MCP events from the command line**

One run of the MCP Inspector CLI client is enough to see all the event types a server offers, because the listing spans all pages; that method is `events/list`. Polling is narrower, covering one event type a single time. The type is named with the required `--event-name`, `--event-arg` and `--cursor` may be added, and the method is `events/poll`.

```bash
mcp-inspector --cli https://api.example.com/mcp --transport http --method events/poll --event-name <name>
```